The backend of a grant-writing assistant knows exactly which nonprofit triggered each call, and it writes that name to its own logs. The requests that reach Claude carry nothing that ties them to a particular nonprofit. Now the company is starting to offer Enterprise Frontier Safeguards (EFS) to these nonprofits, its end customers.

With EFS, requests are attributed through user profiles: you send the relevant user profile's ID on each request. Which ID is relevant depends on the offering's classification. The assistant is a promptable offering, so each nonprofit has a single user profile, or two if it serves Claude to its own customers. The developer creates those profiles, saves each ID next to the account record, and includes the matching ID on every outgoing request. Promptable traffic must not be sent under a shared profile.